**Q: PulseAudio is installed on my server. Is there some config file the Zoom Video SDK for Linux needs before audio works?**

A: There is. The video-sdk/linux skill in the partner-built Zoom plugin for Claude (anthropics/knowledge-work-plugins) labels its PulseAudio configuration step critical for audio. The step creates `~/.config/zoomus.conf` with two lines: `[General]`, followed by `system.audio.type=default`. During the same setup, the skill also creates a log directory at `~/.zoom/logs`. These are the commands it gives:

```bash
mkdir -p ~/.config
echo "[General]" > ~/.config/zoomus.conf
echo "system.audio.type=default" >> ~/.config/zoomus.conf

# Log directory
mkdir -p ~/.zoom/logs
```